**Q: A job on a remote system hung. I thought `max_wait_seconds` would kill it, yet the tool call is still marked running after the limit passed. Why?**

With async tools on the Claude Messages API, that limit covers a single wait, meaning one period in which your application leaves Claude's `wait` call unanswered. It doesn't end the running tool call, and Claude can call `wait` again. To give up on a call that never finishes, your application has to end that call early.

For each wait, the limit is the smaller of Claude's `timeout_seconds` input and the tool's `max_wait_seconds`:

```json
{ "type": "wait_20261101", "name": "wait", "max_wait_seconds": 600 }
```

Here, a `timeout_seconds` of 900 gives a 600-second limit. With neither value set there's no limit, so consider one of your own. The API enforces neither value.